Drivers stuck behind a closed garage gate expect quick help, so the developer of a parking app is wary of a proposal to sort each message through two Claude API calls in place of one. The app has more than 20 ticket categories.

The proposal is a hierarchical classifier, in which categories form a tree and classifiers run at every level. Its cost is time: multiple classifiers can increase latency. For that reason Anthropic recommends implementing it with Haiku, the fastest model. In a Python SDK project, the stages can share one setting:

```python
DEFAULT_MODEL = "claude-haiku-5-5"
```

Its benefit is that each parent path can have a different prompt. A gate-access branch and a permit-billing branch could each carry their own examples and rules, allowing more targeted, context-specific classification that can improve accuracy and nuance.